The SpotDraft plugin for Claude, which connects Claude to a SpotDraft contract workspace, lists 24 tools in the Claude marketplace. Twenty of them have names that begin with `get_`, such as `get_contract_list` and `get_templates`. The remaining four are `add_contract_comment`, `create_contract_approvals`, `create_legal_intake` and `delete_legal_intake`.